**Verification Portal: location of the ZDR terms and who accepts them**

Anthropic's Verification Portal holds the **Platform Zero Data Retention terms** under **Programs**. These terms unlock the eligibility list used to check which customers can be offered zero data retention (ZDR) on certain models. Acceptance belongs to an admin of the organization that creates your user profiles. The way into the portal varies with where that organization is: the Claude API, Claude Platform on AWS, or Claude Models on Google Cloud. Accepting too early can give ZDR to ineligible customers.